During live esports matches, the recap agent that Jun built on the Claude API finishes its summary after the next round has begun. He needs to know how slow it really is, whether another model is quicker, and how to make the agent aware of the clock.

Claude Platform covers speed on three pages, one for each of these questions. Reduce Latency (`https://platform.claude.com/docs/en/test-and-evaluate/strengthen-guardrails/reduce-latency.md`) lists ways to cut latency, the delay before results arrive, and says how to measure it. Models Overview (`https://platform.claude.com/docs/en/about-claude/models/overview.md`) compares latency across all Claude models.

The third is less obvious from its title. Cost Optimization (`https://platform.claude.com/docs/en/about-claude/models/optimizing-for-cost-and-intelligence.md`) explains how to tell the model that time matters and how to show it the elapsed time, which fits an agent racing a match schedule.